At month's end, Greta, the finance lead of a children's clothing label, cares less about individual parcels than about bills, sales channels and overall performance questions. She has heard that Claude can connect to the company's ShipBob account and asks whether the link covers anything beyond stock counts and order lookups.

It does. Most tools in the ShipBob connector for Claude fall into three groups, for inventory, orders and products, but three tools sit outside those groups:

```
channels-get-channel
ask-analytics
billing-get-invoices
```

By name, `billing-get-invoices` concerns invoices, `channels-get-channel` concerns channels, and `ask-analytics` concerns analytics. The channel tool fits the connector's reach, since it gives Claude live access across every channel and fulfillment center on a merchant's account. ShipBob's listing in the Claude marketplace also says merchants can ask questions and get back data they would otherwise build a report for.